**Confirming a custom skill upload and keeping its ID**

Once a custom skill has been uploaded through the Anthropic Python SDK, two things remain: check that it arrived, and keep a handle for using it in Messages requests later. The Claude Cookbook tutorial from October 15, 2025 does the check by printing the version and, for its financial ratio example, the creation time. The handle it saves is the skill's ID. On the object that `client.skills.create` returns, these values are `latest_version_id`, `created_at` and `id`.

```python
skill = client.skills.create(display_name=display_name, files=files_from_dir(skill_path))
print(skill.id, skill.latest_version_id, skill.created_at)
```